Phase 3 studies are "expanded controlled and uncontrolled trials," according to 21 CFR 312.21 as quoted in the clinical trial protocol template of Anthropic's anthropics/healthcare repository. They are performed after preliminary evidence suggesting the drug's effectiveness has been obtained. Their aim is to gather the additional effectiveness and safety information needed to evaluate the drug's overall benefit-risk relationship and to provide an adequate basis for physician labeling. They usually include from several hundred to several thousand subjects.